**Q: I already use GBD Compare regularly. Am I right that the Claude connector is meant to sit beside IHME's own tools and not take over from them?**

Yes, that matches how it is positioned. The Claude marketplace listing for the IHME GBD connector describes it as "a fast, conversational front-end for exploring GBD data," where GBD is the Global Burden of Disease study from the Institute for Health Metrics and Evaluation (IHME). The listing names two IHME tools, GBD Compare and the Results Tool, and says the connector complements them rather than replacing them. What the connector adds is a conversational route: you ask Claude a question in natural language and refine the results with follow-ups.